**Q: We just moved to the Enterprise plan. How can Claude actually browse the web for our people in Cowork, and do we have to pick a single method?**

Claude Cowork gives Claude two routes to the web. The first is a browser built into the Claude Desktop app. The second is each user's own Chrome browser, which Claude operates through the Claude in Chrome extension. You aren't forced into one choice: an organization can enable the built-in browser only, Claude in Chrome only, both together, or neither. These organization-level browser controls for Cowork are available on Team and Enterprise plans, so your Enterprise organization has them.